`/tax-prep` is offered at Step 9 of the month-end-prep skill in Anthropic's Small Business plugin, and only to US businesses. When the ledger is Xero, the organisation details decide whether the offer is made at all. Those details are the base currency, country and financial year end, which the skill tells Claude to read from Xero once at the start of the close if the business context does not already carry them.